**Catching up on a busy launch channel in Slack**

Falling behind on a campaign channel is common in launch week, since copy edits, decisions and status notes arrive constantly. A summary is easier to verify when it covers a stated period, so the request should carry a boundary such as `since Monday`. It can also list what to report: the decisions made, the items still open, and whatever is waiting on marketing. Tagging `@Claude` in the Slack channel with that message produces a time-bounded channel recap from Claude Tag.